# Specification: a pre-merge check for Claude API requests that carry PHI

**Purpose.** This check is for a codebase that sends protected health information (PHI) to the Claude API from a HIPAA-enabled organization, under a Business Associate Agreement (BAA) with Anthropic. It flags two kinds of change for human review.

**Rule 1: inspect every compiled schema.** The check applies to JSON schemas used with structured outputs and to tools that set `strict: true`. The API turns those schemas into grammars and caches them separately from message content, without the PHI protections given to prompts and responses. PHI is therefore prohibited in schema definitions. Four locations need inspection:

- property names
- `enum` values
- `const` values
- `pattern` regular expressions

A fragment built from a patient record fails:

```json
{ "record_id": { "type": "string", "const": "MRN-204871" } }
```

The passing version fixes only the type:

```json
{ "record_id": { "type": "string" } }
```

The record number moves into the prompt. Message content is the only place for patient-specific information, since HIPAA safeguards protect it there.

**Rule 2: flag any beta feature.** Beta features are generally outside the BAA. A reviewer approves one only if Anthropic's feature eligibility table explicitly lists it as eligible and the signed BAA covers it.

**Why runtime errors can't replace the check.** A HIPAA-enabled organization may get a `400` `invalid_request_error` naming ineligible features, but a request that succeeds is no proof of coverage.

**Out of scope.** Flagged content and legal holds are excluded from HIPAA readiness, and no code change alters that. The check has nothing to test for them.